**Async tools and thread replays**

Async tools on a message thread (beta, header `message-threads-2026-08-12`) can involve two kinds of block for a call: a `tool_result` block with `status: "running"`, and a later block for such a call. The SDK thread helper may have to replay the conversation, sending all of it in a new create request after a continue request returns an error such as `thread_not_found`. In that replay, both kinds of block are resent just as you originally sent them.